A question that appears before a plugin file is sent can mean the file may contain a secret key. The file is checked for such keys ahead of sending, and a possible match prompts the request for confirmation. The Claude Code 2.1.323 release of November 12, 2026 listed this change for two places: claude.ai chats and Cowork tasks.